**The export that stops early**

An analyst at a 900-person consultancy exports everyone's Claude spending caps and finds only the first 20 people in the file. Her next idea is to request page 2, page 3 and so on by number.

List Effective Spend Limits in the Claude API, available to Claude Enterprise organizations and not to Claude Console organizations, uses a cursor instead. Each response from `GET /v1/organizations/spend_limits/effective` includes `next_page`, which is a string or null. That string is an opaque cursor: a value to be handed back as received rather than built or interpreted. She passes it as the `page` query parameter of the following request.

```bash
curl -G https://api.anthropic.com/v1/organizations/spend_limits/effective \
    --data-urlencode "page=$NEXT_PAGE" \
    -H 'anthropic-version: 2026-10-21' \
    -H "Authorization: Bearer $ANTHROPIC_API_KEY"
```

Here `$NEXT_PAGE` holds the `next_page` value of the previous response.